A hackathon organizer wants Claude's repository lists wiped from the terminal once judging ends, and wonders what "empty" should look like on the command line.

In the Claude Tag API (beta, Claude Enterprise organizations only), Update Bundle Repositories clears a Bundle's list when it receives an empty list or `null`, and the client's empty list is the recommended form. In the CLI, `--repository '[]'` clears the write access list and `--read-only-repository '[]'` clears the read-only list. Elsewhere the value is `[]`, or `[]string{}` in Go and `List.of()` in Java.

Cleared lists don't mean that all access has ended. A session can still write through another Bundle, and a running session keeps what it already copied. Access that the lists leave out, such as to a personal account's repositories, stays in the Bundle and has to be changed in claude.ai.